**Q: Python Claude Agent SDK. `block.input["taskId"]` on a streamed `TaskUpdate` sometimes isn't there. Bug?**

No. The streamed tool input shows the raw key names the model emitted. Claude Code repairs near-miss names before it executes the tool, mapping `id` or `task_id` to `taskId`, but that repair isn't reflected in the stream. Try all three names. The new status comes from `block.input.get("status")`, and a new task's title comes from `subject` on a `TaskCreate` block:

```python
if block.name == "TaskCreate":
    print(f"+ {block.input.get('subject', '')}")
elif block.name == "TaskUpdate" and block.input.get("status"):
    task_id = (
        block.input.get("taskId")
        or block.input.get("id")
        or block.input.get("task_id")
    )
    if task_id:
        print(f"  {task_id} -> {block.input['status']}")
```

Here `block` is a `ToolUseBlock` from an `AssistantMessage`, in a session that has the Task tools.